On a freshly issued laptop, Lucia wants to test whether an AI model can word delay announcements for the ferry-timetable system her company writes in Java. She needs a checklist of what the machine must have first.

The Claude API Java quickstart, which uses the Anthropic Java SDK, has two prerequisites. One is a JDK at version 25 or later. The other is a build tool available on the `PATH`: Gradle or Maven, and either one is enough.

With those in place, Lucia creates a project directory that contains a Java source directory:

```bash
mkdir -p claude-quickstart/src/main/java && cd claude-quickstart
```

She adds a build file for her chosen tool, then saves the program that calls Claude (`Model.CLAUDE_OPUS_5_6`) as `QuickStart.java`. That file belongs in the project's Java source directory, which is usually `src/main/java/`.